Component Planning is Phase 2 of Anthropic's create-cowork-plugin skill, where Claude decides which component types a new Cowork plugin needs. Skills suit specialized knowledge that Claude should load on demand, and also user-initiated actions. MCP servers handle integration with external services such as databases, APIs and SaaS tools. Agents, marked uncommon, are for autonomous multi-step tasks. Hooks, marked rare, cover things that should happen automatically on certain events, such as enforcing policies, loading context or validating operations.